**One failure, two signals**

Amara is a platform engineer at a travel booking company. Some of her company's Claude traffic goes through Amazon Bedrock and some goes to Anthropic's API. She is writing one shared routine for replies that don't fit the expected structure and asks whether a single check is enough.

She needs two. Structured Outputs v2, used by Claude Opus 5.6 and Claude Sonnet 5.6, dropped the guarantee that a response matches the developer's schema. Anthropic's changelog entry of Dec 21, 2026 described two ways a mismatch shows up. A response that can't match ends with the new stop reason `schema_enforcement_failed`. On Amazon Bedrock, at the time of the entry, a 400 error came back instead. Anthropic said that "apps need to handle both." Amara's routine should therefore inspect the stop reason on completed responses and also catch the 400 error from Bedrock.